**Runbook: rolling back a regressed system prompt in Claude Managed Agents (Python SDK)**

Use this procedure when new sessions behave worse after someone updated an agent's `system` prompt. An agent is the stored configuration, and a session is one stateful interaction that references it.

1. **Find the current version.** Call `GET /v1/agents/{id}` and read `.version`. Versions are sequential integers starting at 1, and the number rises with every update that changes the agent. An update that changed nothing added no number. If the response shows 8 and the prompt edit was the last change, the earlier configuration is version 7. Your own records can confirm it if you saved the `version` that `agents.create()` and `agents.update()` return alongside `agent_id`.

2. **Check how sessions reference the agent.** The string shorthand, like an object without `version`, resolves to the latest version at the moment the session is created. Code such as this has been picking up the bad prompt:

```python
session = client.beta.sessions.create(
    agent="agent_abc123",
    environment_id=environment_id,
)
```

3. **Pin new sessions to the good version.**

```python
session = client.beta.sessions.create(
    agent={"type": "agent", "id": "agent_abc123", "version": 7},
    environment_id=environment_id,
)
```

4. **Do not look for a way to repair version 8.** Each version is immutable and the history is append-only. A corrected prompt goes in as a further update through `POST /v1/agents/{id}` and becomes version 9.

5. **Debug while the pin holds.** Updating the agent does not break sessions already running on an older version, and pinned sessions keep a reproducible, known-good configuration. Move the pin forward once the fix checks out.